A short formative math check can reach the classroom as a projected slide deck, with the accompanying teacher guide made as a Claude Doc. That pairing is used on one condition: Step 5 of the skill that builds the check found a **Slides** type. The instructions for this path are in `rendering/claude-artifact.md`, part of Anthropic's `k12-check-for-understanding` skill in the anthropics/k12-teacher-skills repository on GitHub.